Competitive analysis, technical troubleshooting, investment research and literature reviews share a trait: the needed information is not available upfront. Someone must gather it from search engines, databases or APIs, and the best path only emerges during exploration, so the steps cannot be scripted ahead of time. These two properties, an answer that lies outside the question and a route that depends on discoveries, make research an ideal agentic use case, and the Claude Agent SDK is the toolkit for building such an agent.